**Reviewing a colleague's runbook for upgrading self-hosted Claude Managed Agents to 0.20.0. Step one is "kill the server so nothing new gets written." Does that look right?**

No, that step is in the wrong place. The maintenance window opens with stopping the sandboxes, and the server has to keep running while that happens. A sandbox that is stopped when the server is already down loses any memory store files that it hasn't saved yet.

Reorder the runbook so that sessions finish first and the sandboxes stop second. On Kubernetes, the servers are scaled to zero only after the sandbox pods are gone. On Docker Compose, you stop the sandboxes and leave the rest of the stack running, because the backup that follows needs its database.